A vulnerability scan of Tobias's logistics backend stopped before any report was written, and he closed the Claude Code session afterward. He would prefer not to begin again from nothing.

The Claude Security plugin can continue a scan that ran in a Claude Code session and stopped before writing its report. Tobias must leave two things unchanged: his checkout and the scan's `CLAUDE-SECURITY-<timestamp>/` directory. The command has to be entered in the session that ran the scan, so he resumes that closed session first and then types:

```text
/claude-security continue the scan
```

One case rules this out. If the session says that safeguards stopped one of the scan's agents, the scan can't be continued, and Tobias has to start a new scan instead.